The `supplier-quote-request` skill in Claude for Manufacturing tells Claude to find the plant setup first. From the task's own folder, and never using `cd` to move into the plugin, Claude is to run:

```
python3 -I <this skill's folder>/../../shared/scripts/plant_setup.py find
```

It is then told to do the `setup_page_first` step, and after that to read the profile at `profile_path` and any rate at `rates_path`.